On release day, a product marketer at a fitness-app company has a draft that says the new workout planner is live and little else. He expects follow-up questions about who gets it and when. The stakeholder-update skill in Anthropic's Product Management plugin has a Launch update type, for announcing a feature or product launch with details and impact, and it lists six things a launch announcement covers:

1. what launched
2. why it matters
3. key details, namely scope, availability and limitations
4. success metrics
5. the rollout plan
6. feedback channels

His draft covers only the first item. The question of who gets the planner and when falls under availability and the rollout plan. Running `/stakeholder-update` and choosing Launch has the skill direct Claude to structure the announcement around all six.